**Handing a Claude Mythos 5.1 conversation to an older model**

An application might finish the hard part of a task on Claude Mythos 5.1, then pass the full message history to an earlier model for follow-up questions. The thinking blocks in that history don't reach the earlier model, since the API drops them. The same happens to a history that began on Claude Fable 5.1. This is the preservation rule for thinking blocks that came with the September 1, 2026 launch: only the producing model, or one newer than it, gets a replayed block.